Anders distributes a compiled checker, `guard.exe`, to a shipping company's Windows desktops. Installing Git everywhere is off the table, and he is tired of fighting shell quoting just to launch one program before Claude Desktop on 3P uses a tool.

A Claude Code hook, which runs at a set point in a session, can run without a shell when it is written in exec form. Its fields look like this:

```json
"command": "C:\\Program Files\\Guard\\guard.exe",
"args": [],
"onFailure": "block"
```

`command` is an executable's path with no extra quotes; a `.cmd`, `.bat`, or Bash script can't run this way. Arguments go in `args`, which is `[]` when there are none. To pass the project folder, Anders writes `${CLAUDE_PROJECT_DIR}`, braces included. A hook that fails or times out lets the tool call go ahead, so he keeps `"onFailure": "block"` to stop the call instead.